`client.beta().webhooks().verify(&body, &headers)?` applies a pair of checks to each Claude Managed Agents (beta) webhook delivery that a Rust application passes to it. One check covers the delivery's signature and the other covers its timestamp. When the delivery passes both, the call evaluates to the parsed event, which the handler can then work with. Give it the raw request body rather than a parsed value.

```rust
let event = client.beta().webhooks().verify(&body, &headers)?;
// signature and timestamp have both been checked at this point
```